**Q: I'd love to set up the Claude Security plugin in GitHub Actions, but I'm not keen on storing an API key in my repo's secrets. Is there another way for it to authenticate?**

There is, and it is the recommended one. The sample workflows for the Claude Security GitHub Action authenticate requests with a Claude API key, but the plugin's CI documentation recommends setting up Workload identity federation and using that instead, because it keeps no secret in the repository. Alternative authentication methods are available too, such as Google Cloud, Bedrock or Foundry. For one of those, you follow that method's own instructions in place of the setup step that creates a Claude API key.